**Right files, zero scores**

Checking what a file contains in a Claude Code plugin eval requires pointing the grader, the pass/fail check on Claude's output, at that file directly. When `claude plugin eval` gives every case a zero although the run created exactly the expected files, the graders are looking at a list of created paths and never see the text within. That path list is what the value `files` means. Replace it in the grader's `target` or `focus` with the form that selects one file's contents:

```yaml
focus: { source: file, path: <path> }
```